**Q: Which SEC filings does the initiating-coverage skill pull for a public company, and why each one?**

The Company Research guide (Task 1) of the initiating-coverage skill, part of the equity-research plugin in Anthropic's anthropics/financial-services repository, names four types of filing. The latest 10-K, the annual report, supplies the business description, risk factors, MD&A (management's discussion and analysis) and financials. Recent 10-Qs give quarterly updates. The DEF 14A, which is the proxy statement, covers executive compensation and board composition. Finally, 8-Ks report material events, acquisitions and management changes. These filings count as primary sources about the company and apply only when it is public; private companies are researched from a separate list of sources.